To look tidy in the logs, a bakery-chain feedback tool submits one small bulk job to Claude every half hour. Each request carries the same long menu-and-policy text, marked for reuse, yet the savings from reuse are disappointing.

The gaps between jobs are a likely cause. The tool uses prompt caching with the Message Batches API, and cache entries there expire after a 5-minute lifetime. After a 30-minute silence, the entry that an earlier job relied on may well be gone.

The recommended practice is to maintain a steady stream of requests so that entries do not expire, which makes cache hits more likely. For this tool, that means avoiding long idle stretches between submissions that share the menu text, while keeping the `cache_control` block the same in every request. Even then, hits in batches remain best-effort, because requests are processed asynchronously and concurrently.